Between centrifuge spins and incubation steps, a protein biochemist gets gaps of five or ten minutes, and never an open hour. She has abandoned two video courses already because each lecture ran longer than her breaks. AI Fluency for Scientists, a beta course on Claude Academy, suits that schedule because every lesson takes 2 to 7 minutes. Lesson 31, for example, is listed at 5 minutes. Most of the lessons are hands-on exercises done in Claude, so she should have Claude open when she begins one and expect to try things herself. A single lesson fits into one wait at the bench, and the full course of 40 lessons adds up to about 3 hours.